**Three Newfront Tools Built with Claude, Compared**

Newfront, a North American insurance platform that Anthropic's customer case study says serves 20% of US startups with unicorn status, uses Claude through the Claude Platform to automate tedious insurance tasks and provide instant support. The case study describes three tools, each aimed at a different group of users.

| Tool | Main users | What it does |
|---|---|---|
| Benefit assistant | Employees | Answers questions about coverage limits, eligible expenses and life event changes |
| Contract review tool | CFOs and legal teams | Provides insights about coverage gaps and suggested adjustments |
| Insurance management platform | Insurance professionals | Processes complex loss run documents automatically |

Each tool replaces a different kind of manual work. Employees who use the benefit assistant get instant answers around the clock and no longer wait on HR emails or business hours. Gordon Wintrob, Newfront's co-founder and CTO, said that the assistant handles sensitive inquiries, from prescription sunglasses coverage to help during a divorce, "privately and accurately."

For legal teams, the work being replaced is back-and-forth correspondence. The case study reports that contract reviews are completed in minutes instead of days, and that time-consuming calls and email chains have been eliminated.

The insurance management platform deals with documents and data. Loss run documents come in inconsistent PDF formats, and the platform uses AI to extract structured data from them. It also removes manual data entry by transferring information between modern and legacy platforms.